After a week of meetings, a marketing manager has an idea in her head, a long chat thread, a call recording, and a data report, none of it yet turned into assignable work. Asana employees handle this with Claude, which is their default AI tool and is connected to the platforms they work in, including Google Drive, Slack, and Asana itself. Arnab Bose, Asana's Chief Product Officer, described the pattern in Anthropic's September 29, 2026 article. A person takes unstructured material, such as an idea, a Slack conversation, a Zoom recording, a Databricks report, or information from Google Docs. "They talk it through with Claude, and then they can pump all of that into the structure that Asana provides with projects and tasks," he said.